**An MCP proposal with an absent author, or one headed in a disputed direction**

Two situations around someone else's Specification Enhancement Proposal (SEP) in the Model Context Protocol (MCP) have different remedies. A contributor who objects to where the author is taking the design cannot take the SEP over on that basis, and the route is a competing SEP. A proposal whose author is unreachable or out of time for it can be handed to a new author, with the first author keeping a co-author role if they want one. That handover is a transfer of ownership.